**Should each helper agent run its own timer, starting when it spawns?**

Not in Anthropic's elapsed-time technique for the Claude API. All agents in a team read the same clock, a whole-seconds marker like `[elapsed 252s]` added to the newest `user` message before each request.

Helpers also receive the urgency sentence that the lead gets. Add it at the end of each helper's brief: "Time matters here: do not spend time that can be avoided, and the earlier a correct result is obtained, the better."

One detail matters if you compare your harness with Anthropic's team runs on Claude Opus 5.5. In those runs, a helper's report reached the lead in a separate message after the clock, not inside the last tool result.